**Dropping the output format for a server-side fallback attempt**

A fallback attempt, the server-side retry after a Claude model declines for policy reasons, inherits the request's output `format` when its entry omits that field. An explicit `null` for `format` removes the format. To clear more at once, so that there is no format, no task budget and the fallback model's default effort, null the entire object. These field-by-field rules apply under the `server-side-fallback-2026-07-01` beta header of the Messages API and govern the `output_config` of each `fallbacks` entry.

```json
{
  "fallbacks": [
    {"model": "<substitute model>", "output_config": null}
  ]
}
```